Weeks after a round of experiments, the developer of a trivia-night question generator finds that the conversations from her old test runs are still stored. She had pictured each run as a throwaway call that leaves nothing behind.

Her agent runs on Claude Managed Agents (beta) with skills attached, skills being reusable file-based packages of expertise. A session in Claude Managed Agents is a stateful resource, and its transcript persists until the developer deletes it. Finishing the task does not remove it, so clearing out the test runs is a step she takes herself.

In line with that design, the feature is not eligible for zero data retention (ZDR). A single exception applies: self-hosted Managed Agents under Legacy ZDR. Outside that arrangement, she should treat sessions that use skills as stored until deleted.